Claude with Amazon Bedrock, a Claude Academy course, contains 8 quizzes. Seven of them close a section: Working with the API, Prompt evaluations, Prompt engineering, Tool use, Retrieval Augmented Generation, Features of Claude and Model Context Protocol each end in a quiz. The eighth is the final assessment quiz, which comes after the Agents section. A completion badge is the last item in the course.